An in-house lawyer at a publisher finds the company's illustrations on another website, and the same morning a letter arrives demanding that the publisher stop using a slogan. She needs to decide whether to act on the first and how to handle the second.

Three commands in the IP Counsel Plugin, from Anthropic's claude-for-legal repository, apply:

```
/ip-legal:infringement-triage [context]
/ip-legal:takedown [context]
/ip-legal:cease-desist [context]
```

Infringement triage assesses whether the copying is worth pursuing, and how. The takedown command covers DMCA takedowns in three forms: sending one, responding to a received notice, or drafting a counter-notice. The cease-and-desist command either handles sending a letter or triages an inbound one, which fits the slogan demand. It follows the approval routing required by her `CLAUDE.md`, the plugin's plain-English practice profile. She supplies the facts of each matter as the context.